# Rate limit, usage credits or spend limit: questions about Claude Tag messages

Claude Tag is Claude working in Slack channels and DMs. Several of its messages sound as though the organization has run out of something, yet they have separate causes.

**We just sent our first request and got "I hit API rate limits". Have we used too much?**
No. Rate limits apply to the momentary rate of requests, and accumulated usage plays no part. A single task fires many API requests in short bursts, so even the very first request can trigger the message. It doesn't indicate a configuration mistake.

**What happened to the task?**
The Claude API rate-limited the organization's traffic partway through the turn, and the work survives. Claude picks up where it stopped after the automatic retry, or after you wait a moment and mention it in the same thread.

**The message now says "I hit API rate limits and stopped after retrying. Wait a moment, then mention me to continue." What changed?**
The automatic retries have run out. Wait briefly, then mention Claude in the thread.

**Is this the channel spend limit?**
It isn't. A message that mentions a spend limit describes a different problem from a rate limit.

**What about "This request needs usage credits that aren't available and I couldn't finish this turn"?**
That one is about balance. The organization's usage credits can't cover the request, so the turn ended early, though the session (the run of work behind the thread) remains. An admin, the person who manages the organization's Claude account at claude.ai, has to enable or purchase usage credits there for the organization.